A developer building a homework-grading service wants an agent to run students' Python scripts in throwaway containers that she doesn't have to host. She also hopes that picking an older Claude model will get her a generally available version of that hosting.

Cloud sandboxes in Claude Managed Agents fit the first goal. An environment with `type: cloud` defines the sandbox configuration, and each session gets its own fresh Linux container. The second hope doesn't work out: cloud sandboxes are in beta on every model. Choosing `claude-sonnet-4-6` over `claude-opus-5-6` leaves the status unchanged, so she should plan for beta whichever model she selects.

In the Python SDK, the call sits under `client.beta`, and the feature requires the beta header `managed-agents-2026-04-01`:

```python
environment = client.beta.environments.create(
    name="grader",
    config={
        "type": "cloud",
        "networking": {"type": "limited", "allow_package_managers": True},
    },
)
```